**How to estimate the cost of an eval hill-climb on a Claude app**

An eval hill-climb reruns a fixed test set after each change to a Claude-powered app. When the user asks what it will cost or gives a budget, build the estimate from real numbers.

1. **Total the tokens.** Take a recent results file and sum the `usage` fields over every case. If no file exists, do a small sample run. When a model grades the outputs, add those judge calls too.
2. **Apply the right prices.** Multiply by the per-token prices of the provider that serves Claude for this app. First-party Claude API prices cannot be assumed for Bedrock, Vertex or another provider, so ask or look them up. Cached reads cost far less than base input tokens, at a rate that differs by model. The result is $X, the cost of one pass at one rep (a rep is one repetition of the set).
3. **Time the pass.** Measure a real run from start to finish and scale that figure. Wall-clock time is measured, never guessed.
4. **Allow for analysis.** Each round includes turns spent reading transcripts and proposing a change. Add a rough allowance, which is typically small next to the eval.

The loop total covers the baseline plus every planned round:

```
(N + 1) × R × $X
```

Here N is the number of rounds and R is the number of reps. Present this figure and ask what total spend the user is comfortable with. That amount becomes the ceiling for the loop.